**I just came across the Melon plugin in the Claude marketplace. I assumed it only shows top charts, right? Or does it do more than that?**

It does more than show charts. The Melon plugin's marketplace listing describes three capabilities. First, you can browse detailed information about artists, albums, and tracks. Second, you can search for songs and playlists, using Melon charts and trending keywords to find them. Third, the plugin offers personalized recommendations, which are based on the songs you love and the ones you listen to most. Charts are therefore one way of finding music in the plugin, alongside keyword search, detail lookups and recommendations drawn from your own listening. The listing says the service is currently available in Korean only.